Claude Fable 5 follows standing instructions more closely than earlier models, Anthropic reported finding in its July 16, 2026 article "Working with Claude Fable 5 in Claude Cowork." The company also said it had found the model better at using saved material when needed. The observation came in the article's advice on tuning writing style, which covers project instructions, memory and skills that capture a user's voice.